Code that grouped the Claude Admin API's legacy cost report by `description` needs rework when it moves to the beta Usage and Cost Analytics API, where that grouping is gone. What `/v1/organizations/analytics/cost` offers is a split by `token_type` and `cost_type`, on top of as many as five ordinary dimensions. All filters apply to `/usage` and `/cost` equally. Dimensions you didn't pick come back `null`, so name the ones you want with `group_by[]`:

```
GET /v1/organizations/analytics/usage?starting_at=...&group_by[]=product&group_by[]=actor
```